A device-management specialist at an engineering consultancy normally lets laptops drift a few app versions behind. The firm uses Claude Desktop on 3P through Amazon Bedrock Mantle, developers rely on Auto mode, and the team installs Claude Code on its remote SSH build hosts itself.

That drift has a deadline. Claude Code's built-in safety check, which reviews actions in Auto mode when the provider doesn't, ends on February 16, 2027, at 10 AM Pacific Time (18:00 UTC). After that, turns in Auto mode can fail on Claude Desktop versions earlier than 19.9903.1.

Before the date, every device needs Claude Desktop 19.9903.1 or later. Order matters for this team: because it installs Claude Code on SSH hosts itself, it updates those hosts first and the desktop apps after.